Phoenix by HG Insights, a plugin in the Claude marketplace, has 12 tools whose names begin with `company_`, such as `company_technographic` and `company_spend`. Its tool list does not end there. It also includes two contact tools, `contact_search` and `contact_enrich`, and one tool named `web_search`, which brings the plugin's total to 15 tools.